Auto mode in Claude Code is available on every provider, with version requirements on three of them. On Amazon Bedrock, Google Cloud (Google managed), and Microsoft Foundry, auto mode with Opus 4.6 or Sonnet 4.6 requires Claude Code v2.1.328 or later. On those same providers, auto mode with Haiku 5.5 requires Claude Code v2.1.293 or later.